`CLAUDE_RUNNER_CLIENT_PLATFORM` names the client surface that created a session, with values such as `web_claude_ai`, `desktop_app`, or `ios`. A Claude Code self-hosted runner sets it for the `post-session` lifecycle hook, the script that runs after the Claude Code child exits, on v2.1.229 or later. The variable is unset when the session has no recorded or recognized surface, so under `set -u` reference it this way:

```bash
"${CLAUDE_RUNNER_CLIENT_PLATFORM:-}"
```

Self-hosted environments are in public beta on Team and Enterprise plans.